**Managing Claude Code plugin marketplaces from a shell**

To control which marketplaces Claude Code installs plugins from, you can work from your shell. Adding, listing, refreshing, and removing marketplaces are all handled by subcommands of `claude plugin marketplace`. A script can check the result through the exit code, which is `0` when the command succeeds and `1` when it fails, as with the rest of the plugin commands. Spell the scope option as `--scope`, because the abbreviation `-s` doesn't exist for the marketplace subcommands.

```bash
claude plugin marketplace add your-org/your-marketplace --scope project
```